**Q: I've looked at a fair number of marketplace listings, and my recollection is that Fever Event Discovery exposes just two tools. Correct?**

That's right. The Claude marketplace listing for Fever Event Discovery shows two entries under its "Tools" heading:

- `search_cities`
- `search_events`

Those are the only tools it names, and it gives their names without individual descriptions or parameters. What the listing does describe is the product as a whole: discovering live entertainment worldwide through Fever, searching events by city, date, location or keyword, filtering them by popularity, price, rating or proximity, and getting event details.